**Seeding files or a git repository before a plugin eval run**

Some Claude Code plugin test cases need files or git history in place before Claude reads the prompt. A Bash script in the case directory creates them. That script is not confined by the agent's sandbox and executes as your user, so `claude plugin eval` skips it unless you opt in, and you should opt in only for suites authored by you or your organization. The opt-in flag is `--scaffold`, and the script's filename goes in `context.scaffold_script` in the case's `case.yaml`. Plugin evals require Claude Code v2.1.269 or later.

```yaml
schema_version: "1.1"
name: changelog-from-diff
context:
  scaffold_script: fixture.sh
```